The signal that a repository is ready for automatic fixes is that the commits Claude's PR Steward pushes match what your reviewers would do. Until then, keep the repository's **Steward** setting on **Manual (@claude steward)**, and once they match, switch it to **On**. Expanding to another GitHub repository follows a fixed order: require reviews there with branch rules, add the repository, turn on PR Steward for it, and run a test. These settings live on the **Claude Ship** page and need an Owner role or the Claude Ship Admin permission.